# Enterprise Frontier Safeguards alongside Legacy ZDR and a BAA

Two existing arrangements with Anthropic change how Enterprise Frontier Safeguards (EFS, in beta) is set up on Claude Models on Google Cloud (Anthropic managed): Legacy Zero Data Retention (ZDR) and a Business Associate Agreement (BAA).

The general procedure is the same for everyone. An admin creates a fresh workspace, regardless of how many exist and never the Default Workspace, then selects the **Enterprise Frontier Safeguards** card, chooses the organization's bucket under both storage settings, adds a key if one is used, and saves a single time. Requests wait until the setup is checked. The card can be chosen as the workspace is created, or afterward on the Claude Console's Data retention page with that workspace selected.

Legacy ZDR removes the second path, because the card can't be selected for an existing workspace on **Legacy ZDR**. If the card is unavailable during creation, such an organization shouldn't create the workspace. The admin checks whether the bucket passed **Test setup** and, if it did, contacts the Anthropic account team.

Holding both Legacy ZDR and a BAA brings in protected health information (PHI) rules, which apply at two points:

- **When getting access.** The company should use EFS in a new organization. It should not confirm that the current organization is free of PHI, neither in the Verification Portal nor by way of its account team.
- **When access is already in place.** An organization that has EFS access and both arrangements sees a required checkbox about PHI in the Claude Console. The checkbox appears every time EFS is turned on for a workspace.

A BAA alone doesn't prevent EFS use on this platform.